Sprint planning at a music-lesson marketplace includes a one-day ticket: create a fresh Google Cloud Storage bucket and point the teacher-matching assistant's Claude workspace at it in place of the current one. The ticket lists only engineering tasks.

It needs a conversation at the top. The current bucket is customer-owned storage for Enterprise Frontier Safeguards (EFS), which is in beta on Claude Platform. Anthropic limits the number of buckets, so an organization on Google Cloud Storage should talk to its Anthropic account team before moving to a new one.

The same applies to an organization that wants to move from an Amazon S3 bucket to a Google Cloud Storage bucket: the account team comes first, for the same reason. The marketplace should make that conversation the ticket's first task and schedule the move after it.